An engineer at an education company wrote the instructions for his app's AI tutor in an afternoon. Usage has since grown, and he wonders how experienced teams approach those instructions once many customers depend on them.

Writing the instructions given to a model is called prompting, and Anthropic's webinar "Building Products on Claude Opus 4.7" lists "Prompting in production" among its topics. The topic pairs two perspectives. One is Anthropic's practical prompting guidance. The other is how Solve Intelligence and Blitzy, two companies that run Claude in production, think about prompting strategy at scale.

The pairing suits his question, because he hears advice from the company that makes Claude next to the thinking of teams that build products on it. The webinar is available on demand on claude.com, and Marius Buleandra of the Applied AI team is Anthropic's featured speaker.